A hospital quality manager has staff who spend long hours pulling structured data out of surgical cases, and he wants to know whether anyone has measured how much AI can shorten that work. Carta Healthcare offers one set of figures. The company uses Claude to power its clinical abstraction platform. According to Anthropic's guide "The Founder's Playbook: Building an AI-Native Startup," the platform processes 22,000 surgical cases per year and cuts data abstraction time by 66%. The guide lists Carta Healthcare among its founder stories, and both numbers describe that company's platform as the guide reports it.